Efficiency and cost are the criteria behind the guidance that Balyasny Asset Management gives its investment teams on picking between AI models. For systematic and coding work, those teams had a go-to frontier model when Chief AI Officer Charlie Flanagan spoke with Anthropic in an interview published in September 2026, and he named it as Claude Fable 5.